Scheduling and publishing social media posts from Claude is the job of a marketplace plugin that reaches eleven platforms. According to its listing, posts can go to WordPress, Tumblr, Threads, Bluesky, Pinterest, LinkedIn, X, TikTok, Facebook, Instagram and YouTube. The plugin that does this appears in the Claude marketplace under the name JuzPost - Social Media Scheduler.